The scope `read:compliance_org_settings` no longer grants anything in the Claude Compliance API. Scopes are the permissions an API key carries, and this one is retired: it authorizes no request, and it cannot be selected or granted when a key is created. The settings call, `GET /v1/compliance/organizations/{organization_id}/settings`, requires `read:compliance_org_data`, the scope that the other organization endpoints also use. The endpoint's 403 message lists the read-only audit scope `read:org_audit` as accepted too.